Analysts at Ingrid's research firm ask a few dozen careful questions a day of a report archive. Nobody minds a short wait, but a missed passage costs them an afternoon.

Ingrid, their developer, should consider the full reranking pipeline from the Claude Cookbook guide "Enhancing RAG with contextual retrieval" (September 13, 2024). The guide recommends it for RAG systems that need maximum accuracy and can tolerate latency. The pipeline retrieves ten times the needed chunks using contextual embeddings (context added to each chunk before embedding), then has Cohere's `rerank-english-v3.0` keep the highest-scoring ones. On the guide's codebase dataset it reached 95% Pass@10, meaning the correct chunk was in the top ten for 95% of queries.

Two costs come with it: 100-200 ms of added latency and about $0.002 in API costs per query. At 50 questions a day, that is roughly $0.10.